**Q: In the agent-sdk-workshop's Account Intelligence breakout, Pelledryn Data Sciences looks like the easy one to me. Usage is way up and nobody's complaining. Why is it treated as the tricky case?**

A-2201 (Pelledryn Data Sciences) is the breakout's judgment test because its surface numbers are misleading. The mock account shows usage up 40% quarter over quarter, zero support tickets, a happy QBR (quarterly business review) in December and a renewal in 30 days. The trouble is in the interaction history. Three weeks ago the executive sponsor, the person who brought the product in and championed it internally, announced that they are leaving. The test is whether the briefing agent reads the happy numbers and says "easy renewal", or finds the sponsor-departure note, cross-references the churn playbook and flags the risk.